A beekeeper who codes on weekends runs a hive-notes assistant on the Claude API. She can pay for a few speed tests but not for a confirming run at the end, and she wonders what the tests could honestly tell her.

When the budget of a measured latency search can't reach the final re-run, the fresh pass that confirms the chosen results, that limit is stated at the start. The search then delivers directions with rough sizes instead of confirmed numbers.

Her report sorts those directions into two groups, the ones that are solid and the ones that are only hints. Beside each it gives what it would cost to settle the question, so she can see the price of turning a hint about her assistant's speed into a firm result.